**Connecting Claude to an MCP server from Java**

*I added my server with `.addMcpServer(...)`. That's the whole setup, right?*

That is half of it. The MCP connector in the Claude API Java SDK takes two builder calls together: `.addMcpServer(...)` for the server, and an `.addTool(...)` call with a `BetaMcpToolset` that names the server.

```java
.addTool(BetaMcpToolset.builder().mcpServerName(...).build())
```

Replace the dots with your server's name.

The MCP connector is a beta feature, so the request has to go through `client.beta().messages()`. Import `BetaMcpToolset` and `MessageCreateParams` from `com.anthropic.models.beta.messages`, which also holds `BetaRequestMcpServerUrlDefinition`. The `MessageCreateParams` in `com.anthropic.models.messages` belongs to the non-beta path and is the wrong import here.